A new hire, Sofía, is told that her team "has a Claude Code plugin for deployments" and given only a GitHub repository name, `your-org/your-marketplace`. She was about to clone it and copy folders around by hand.

That repository is a plugin marketplace, a catalog that Claude Code can install from by name. From her shell she adds it once, then installs the plugin:

```bash
claude plugin marketplace add your-org/your-marketplace
claude plugin install deploy-helper@your-marketplace
```

The argument to `marketplace add` can be a GitHub `owner/repo` shorthand, as here, or a URL, or a path. The install command names the plugin in `name@marketplace` form. Authors should give users these two lines with their own source and names filled in.